Priya, a backend developer, knows that her team published a newer version of their review plugin. She opens Claude Code, lets it sit idle while she reads email, and later finds the old files still on disk.

Claude Code's plugin auto-update has not started, because it is triggered by activity. In an interactive session, Claude Code waits until you send your first message, then waits a random delay of up to ten minutes. After that delay it refreshes every marketplace (a catalog that plugins are installed from) that has auto-update on, and updates on disk the plugins installed from those marketplaces.

Priya should send a message and allow up to ten minutes. Marketplaces with auto-update off are left out of this pass. The new files reach her running session when she runs `/reload-plugins`, or by the next time she starts Claude Code.